# Worked example: applying patches from a Claude Security attack surface analysis

Suppose a maintainer has just finished an attack surface analysis with the Claude Security plugin for Claude Code and wants to act on its proposed changes.

Two stages of the analysis supplied patch files. Default attack surface reduction found code that the default configuration reaches although default functionality never uses it, and it wrote patches to close that code off plus a regression suite to test them. Configuration interaction audit found option combinations that silently disable a security feature, named the exact options and values, and proposed fixes as patch files.

The maintainer does not use the plugin's "Suggest patches" option, because that option does not take an analysis folder; the analysis has already written its own patches. She works through them like this:

1. She opens `attack-surface-patches/` and reads its index, `PATCHES.md`. It tells her which patches are ready, which were set aside and for what reason, and which may clash with one another.
2. She reads each patch before applying it, since none of them has been tested.
3. She applies the regression suite's patch before any other.
4. She runs the suite to see its results before the changes.
5. She applies the patches that the suite tests.
6. She runs the suite a second time.

Every proposed change remains a patch file until she chooses to apply it.